The `content` array of one user message in the Claude API can hold a cached preamble and an uncached question as separate text blocks. The first block carries the `cache_control` marker, which ends the prefix that prompt caching stores:

```json
"messages": [{"role": "user", "content": [
  {"type": "text", "text": "<shared context>", "cache_control": {"type": "ephemeral"}},
  {"type": "text", "text": "<varying question>"}
]}]
```

The second block has no marker, because its text differs on every request. Marking it would make each request write a distinct cache entry that is never read.